After a migration to a current Claude model, a warehouse-scheduling assistant returns no errors, so its developer marks the old request settings as fine. She is about to compare model costs with those settings unchanged.

A clean run does not show that the settings are healthy. One measured Claude migration tested legacy thinking configurations, the request settings that govern the model's reasoning. A dated budget-tokens shape was rejected on every current model. The period-correct form that does run everywhere behaved differently: it inflated cost instead of crashing. That outcome is worse than a rejection, because nothing forces the developer to notice it.

Before keeping any cost figure, the developer should check the scheduling assistant's request parameters, the thinking configuration included, against the current Claude API surface. The audit is cheap and needs to run only once.